**Setup token: a credential for setup only**

Setup tokens let the setup component of a Claude Enterprise MCP tunnel add its certificate authority (CA) to the tunnel through the tunnel certificate API, which is in beta. On a Docker Compose install that uses the **Setup token** certificate option, the token's job ends when setup passes, and it should be revoked right then. Neither the running stack nor its certificate renewals use it. Leaving it active carries a risk: whoever holds the token can add a CA to the tunnel or revoke one until the token is revoked or expires.